**Is data from Anthropic's commercial products used to train models?**

Data that a customer shares while using Anthropic's commercial products is not used to train Anthropic's models, with one exception that depends on the customer's own choice. Commercial products here include Claude for Work and the Anthropic API. The exception applies when the customer decides to take part in Anthropic's Development Partner Program. A customer that has not chosen to join that program stays under the no-training rule.